The Zoom Meeting SDK for Web has two integration options, as described by the `zoom-meeting-sdk-web` skill in the partner-built Zoom plugin for Claude. Client View is the first: it delivers a full-page meeting with the familiar Zoom UI. Component View is the second: its UI is embeddable in the host web application, and its API is based on Promises.